`CMA_SERVER__API_KEY` is the field of the `cma-server-keys` Secret that stores the server API key of self-hosted Claude Managed Agents on Kubernetes. The `ant` CLI takes this key from `ANTHROPIC_API_KEY` when it talks to your server. Read the field from the namespace `cma-server` and decode it:

```bash
export ANTHROPIC_API_KEY=$(kubectl -n cma-server get secret cma-server-keys -o jsonpath='{.data.CMA_SERVER__API_KEY}' | base64 -d)
```

These are a new install's names. With `earlierNames: true` in the server values file, object and command names differ.